**`windowsProfileReadEnv` in the Anthropic Sandbox Runtime**

`windowsProfileReadEnv` is a function of the Anthropic Sandbox Runtime's Windows alpha that returns environment variables pointing each tool at the user's real configuration, for the files that exist:

```js
windowsProfileReadEnv(getWindowsProfileReadStatus({ srtWin }), yourEnv)
```

It can return `NPM_CONFIG_USERCONFIG`, `GIT_CONFIG_GLOBAL`, `PIP_CONFIG_FILE`, `MAVEN_ARGS`, `RUSTUP_HOME` and `CARGO_HOME`. `GIT_CONFIG_GLOBAL` needs git 2.32+, replaces both global files, and is omitted when the user already sets it. The function is needed because a sandboxed process has a profile of its own. The library applies none of the variables; the caller passes whichever it wants in the command's environment.